**Is there something for Claude that edits video? I saw OpusClip's name come up somewhere.**

Yes. AI Producer by OpusClip is a connector listed in the Claude marketplace on claude.com, under the tagline "Edit videos with AI." According to that listing, it lets you "Create an editable talking-head video in chat." A talking-head video is one centered on a person speaking on camera, and the listing describes the result as editable, so you can keep refining it. The marketplace page for AI Producer by OpusClip has an "Add to Claude" button and names the tools that the connector provides.